Each skill attached in Claude Managed Agents (beta) comes at a price in two places. A skill is a reusable, filesystem-based resource of domain expertise, and it adds instructions and metadata that help the model use it. Those take a modest share of the session's context window. Separately, the session's sandbox needs more time to start as more skills are mounted. The recommended practice is to give every agent only the skills its task requires.